# Error reference: refusals when offboarding an S3 bucket from EFS

Enterprise Frontier Safeguards (EFS) is in beta on Claude Platform. When an organization retires a customer-owned Amazon S3 bucket through the Admin API, two kinds of request can be refused: the workspace update that detaches the bucket, and the delete of its External Storage, which is Anthropic's record of the bucket and not the bucket itself.

| Response | Request | Cause | Next move |
| --- | --- | --- | --- |
| `workspace_policy_violation` | Detach that sets `safeguards_storage` to `internal` and `human_review` to `enabled` | The workspace keeps Sealed Safety Data, and the organization's policy requires customer-owned storage or requires Anthropic Human Review to be off | Change the policy, then send the request |
| Refused | Delete | The bucket is `active` | Detach it from every workspace first |
| Refused | Delete | The organization's policy lists the bucket | Remove the bucket from the policy |
| 400 `external_storage_in_use` | First delete | The bucket is `draining` | Get the External Storage and read `status.removal_started` |
| 503 | Delete | Nothing changed | Try again later |

For the 400 error, a `status.removal_started` of `false` means that the error's message holds the instructions. A value of `true` means that removal is underway and can't be undone. In that case, repeat the delete every few minutes until it succeeds. Allow about 30 minutes, and contact the Anthropic account team if refusals continue after an hour.

A bucket in `pending_configuration` or `available` skips that wait, because Anthropic deletes its record at once. The Python SDK call is the same for every status:

```python
import anthropic

client = anthropic.Anthropic()

deleted = client.beta.organization.external_storage.delete(
    "estrg_01SDCCSbTxrXDpWc1phhtcfK"
)

print(f"id: {deleted.id}")
```